**Cleaning up three Slack channels in our Claude Tag Terraform, each for a different reason. Same procedure?**

In one Claude should stop, one leaves Terraform's control, and one should be gone from Claude Tag entirely.

Each `anthropic_beta_claude_tag_slack_channel` resource needs a different action:

- **Claude should stop:** keep the resource and set `enabled = false` in `settings`.
- **Leaving Terraform:** replace the resource block with a `removed` block that sets `destroy = false`. The channel stays in Claude Tag.
- **Gone from Claude Tag:** destroy the resource. This deletes the channel's settings, sessions, memory, and other Claude Tag data, and it can't be undone.

Only the third channel should be destroyed. These resources call the Claude Tag API, a beta limited to Claude Enterprise organizations.